`resumption-2026-10-08` is the beta header that enables Resumable Messages on Claude Platform, the feature for continuing a Claude turn after a response stops. Because the feature is in beta, it is provided under the customer's agreement with Anthropic, such as the Commercial Terms of Service, and under the Beta Services section of the Service Specific Terms. Once a request enables it, the Resumable Messages rules govern a stop in place of the steps that other features describe for that same stop.